Price comparisons are the whole job of a camping-gear retailer's agent, so its sandboxes must reach outside websites. The cluster's own control address is probably out on that same public internet.

The standard Kubernetes install of self-hosted Claude Managed Agents lets sandboxes reach the public internet. A cluster's API endpoint usually has a public address, so sandboxes could reach it too. On Google Kubernetes Engine, print the address, using your cluster's name:

```bash
gcloud container clusters describe my-cluster --format 'value(endpoint)'
```

Then block it by listing it under `egress.clusterCIDRs` in `cma-values.yaml` when installing the sandboxes (an excerpt):

```yaml
egress:
  mode: publicInternet
  clusterCIDRs:
    - 203.0.113.10/32
```

In `publicInternet` mode, sandbox code can still send any data it can read to the public internet. Agents that handle sensitive data or untrusted content call for a narrower mode, chosen before installing.